In launch-your-agent, Anthropic's Claude Code skill for building on Claude Managed Agents, mocking a connector takes one of two forms: an outbox of schema-true payloads or a stubbed custom tool. The patterns and typical endpoint schemas are kept in one of the skill's reference files:

```
references/mock-connectors.md
```

With a mock built this way in v0, the first version, v1 is just the swap to the real MCP server plus vault.